# Design note: how the SEP-1330 enum schemas were checked

**Subject.** Model Context Protocol (MCP) proposal SEP-1330, created 2025-08-11 and now Final, which revised enum schemas for elicitation.

**What needed checking.** The proposal supplied a JSON meta-schema, written for JSON Schema draft-07, as the intended replacement for the `EnumSchema` then present in the MCP specification's `schema.json`. A meta-schema describes what a valid schema looks like. An instance schema is one concrete schema, such as a "Color Selection" field offering red, green and blue.

**Method.** The authors relied on stored validations in the JSON Schema Validator at jsonschemavalidator.net and worked at two levels:

1. Every example instance schema in the proposal was run against the proposed `EnumSchema` meta-schema.
2. Valid and invalid values were run against those example instance schemas.

The first level tests the shape of a schema, while the second tests the answers that a schema accepts or rejects.

**Coverage.** Five varieties were included, and each was tried with one correct selection and one incorrect selection:

- legacy single selection with titles
- single selection without titles
- single selection with titles
- multiple selection without titles
- multiple selection with titles

**Security review.** No security implications were identified. The stated reason is that the change is purely a matter of schema structure and standards compliance.

**Caveat for implementers.** These checks belong to a historical record of the accepted design. Later protocol changes are not reflected in SEP-1330, and the current MCP specification, together with its changelog, holds the authoritative requirements.